Generative Engine Optimization, as Gradial practices it, means helping brands structure their web content for two audiences: human visitors and the AI models that reference it. Gradial, an AI-native platform that runs enterprise marketing operations, offers this with execution built in. Anthropic's case study on Gradial names Generative Engine Optimization as one of the areas in which the company was expanding Claude's role, alongside campaign execution and cross-channel content optimization.